**On whose behalf does Anthropic handle Team and Enterprise data?**

When Users in an organization submit data through Claude for Work (the Team or Enterprise plan), Anthropic handles that data on behalf of the customer organization, which keeps control over it. Someone asking whether Anthropic is the Controller or the Processor of this data has a direct answer: the customer is the Controller, and Anthropic acts as the "Processor."